`mcp_tool_use` blocks carry a `server_name` (`serverName` in Java and PHP, `ServerName` in C# and Go), and it matters when Claude Opus 5.6 rejects an MCP connector server name partway through a conversation. Besides renaming the server in `mcp_servers` and `tools`, update that field in every such block that you send back. Be aware that this edits earlier turns of the conversation, so you might need to drop the failing blocks.